`mentioned_unclear` is the `null_reason` that the clinical-note-extract skill in Anthropic's anthropics/healthcare repository uses when a clinical note does contain text for a schema variable but that text is unreadable, redacted or ambiguous. The value is left null, and the unclear text itself is kept in the `span` field:

```json
{"name": "...", "value": null, "span": "<the unclear text>", "null_reason": "mentioned_unclear"}
```